**Content of a `failed` result (Claude API async tools)**

The `content` of a `failed` result, used to end an async tool call early, has three parts in order: an identifier for the work such as the job ID, any output not sent yet, and a fixed closing text.

```text
Job 12: 150 of 228 tests done. This tool call was stopped before it finished. Its outcome is unknown.
```

The result is only a notice to Claude that the call is over. The job keeps running until the application's own code stops it.